**Q: Our incident-response agent on the Claude API nails every eval case, yet on-call engineers say it flounders on real outages. The cases paste in the error log line so it has context. Is that the problem?**

Very likely. Once a diagnose-or-fix prompt contains the log line, the failing test name or the file at fault, the investigation has already been done for the agent. Your score then shows whether it can read a hint, and says little about whether it can find one.

Rewrite each case around the symptom a user would plausibly report, such as "checkout has been hanging since this morning." Let the agent fetch the logs, tests and files on its own, since that search is the work you want measured.